A library's patron chatbot, built on Claude Haiku 5.5, searches partner catalogs for interlibrary loans, and a search takes minutes. To save a request, the developer bundles a finished search with whatever the patron just typed. Some replies address only the typed question and skip the book that was found.

The search uses async tools on the Claude Messages API: the call gets a `status: "running"` result first and a late `tool_result` afterward. Claude Haiku 5.5 disregards a late result more often when the user's text is in the same message. On this model, when both are ready after Claude ended its turn, the order is:

1. Send a request whose new `user` message holds the late result without the patron's text.
2. Take Claude's response.
3. Send the patron's text in the next request.

On other models, the result goes ahead of the user's text in one message.